**The cloud session can't see this morning's commits**

Tom, a freelance web developer, committed a new checkout module and then ran `claude --cloud` to have Claude Code write tests for it. The session reported that the module didn't exist.

His commits never left his laptop. With `claude --cloud`, the cloud VM clones the current directory's GitHub remote at the current branch, so local commits have to be pushed first. Tom pushes his branch and runs the command again. The exception is when Claude Code bundles and uploads the local repository instead of cloning it, for example when the repository has no git remote.

Two other points shape how he uses the flag. It works with a single repository at a time, and the task runs in the cloud while he continues working locally.